**Which ID and history to keep after restarting a compacted thread**

*Q: Restarted a Claude message thread from a compaction summary. Which ID do I continue from, and where does replay begin if I get a 404 later?*

Continue from the `id` of the new thread's first response, the one returned by the create request that carried the summary. The response that originally contained the `compaction` block was never stored, so its `id` won't work.

Your own copy of the conversation now begins at the `assistant` message that holds the `compaction` block, the summary written by threshold compaction. After a 404 error, replay from that message. Keep sending the `compact_20260112` edit and the beta headers `message-threads-2026-08-12` and `compact-2026-01-12` on every request. The flow is available on the Claude API, Claude Platform on AWS, and Claude in Microsoft Foundry.